**Q: My agent loop on the Claude API slips a "stay on task" reminder into the history, then strips it out on the next call. That keeps the context clean, so it's harmless, right?**

It isn't harmless. Prompt caching on the Claude API matches on the prefix of the prompt, and removing a message you already sent edits that history. The cache misses from the position of the removed reminder onward.

Some models lose more. On Claude Fable 5.2, Claude Mythos 5.2, Claude Fable 5.1, Claude Mythos 5.1, Claude Opus 5.6, Claude Opus 5.5, Claude Sonnet 5.6, Claude Sonnet 5.5 and Claude Haiku 5.5, the deletion also invalidates every thinking block that comes after that point. Leave reminders in the transcript once they've been sent.